"Based on the search results," reads a library reference kiosk's screen, and then nothing follows. The kiosk's code prints one chunk of Claude's reply and assumes that it holds the entire answer.

With the web search tool on the Messages API, an answer can be spread over several `text` blocks. A plain block without citations may come first, and the next block may hold the claim plus a `citations` array of `web_search_result_location` objects. Citations are always enabled for web search. This plain Python loop walks the parsed JSON response:

```python
for block in body["content"]:
    if block["type"] == "text":
        print(block["text"], end="")
        for c in block.get("citations") or []:
            print(f" [{c['title']}: {c['url']}]", end="")
```

The loop prints every text block in order, which can include an opening one in which Claude announces the search, and it tolerates blocks that have no `citations` key.